If a response from the Claude API's beta endpoint `GET /v1/organizations/compliance_settings` says nothing about Access Transparency, there are two possible causes. Either the request did not include `anthropic-beta: efs-2026-10-01`, or Access Transparency is not available to the organization. With the header sent and the feature available, the response reports its status as `"enabled"` or `"disabled"` under a `type` key. That status lives in the read-only `access_transparency` field, a `BetaAccessTransparency` object.